**Plugin warnings in Claude Code 2.1.325**

The add-marketplace confirmations, the plugin recommendation prompts and the plugin install warning are three messages that Claude Code shows around plugins and the marketplaces they are installed from. Claude Code 2.1.325 (November 13, 2026) revised all three. Each was updated to say that plugins can run code on your computer, with access to your files and shell.